The `_wo` suffix marks a write-only argument in the Anthropic Terraform provider (beta), and such arguments are where secrets go. They need Terraform 1.11 or later. Feed one from a variable declared as ephemeral:

```hcl
variable "secret_value" {
  type      = string
  ephemeral = true
}
```

Pass `var.secret_value` to the `_wo` argument and set the matching `_wo_version` on the resource. To rotate the secret, change `_wo_version`, which sends the new value.